Saved chats in Claude can no longer be reached after the account that holds them is deleted, and the deletion can't be reversed. This affects people who close an old account in order to use Claude with a different email address. Anyone who wants to hold on to their data is advised to export their Claude data while the account still exists.